**Connector calls arrive with no URL, or with a private address. Normal?**

*Some `third_party` tools show an internal host and others show nothing. I treated the blank ones as built-in and harmless.*

Both cases are expected, but drop that assumption. When Inference hooks (a Claude Enterprise feature) set `tool_info.type` to `"third_party"`, the tool lives on a server Anthropic knows of, for instance a connector or an MCP server. Knowing of a server is different from vetting it, and the value makes no vetting claim.

Only some of these tools include `origin`, which holds the scheme, host and non-default port from the server's URL. Private and local addresses, `localhost` among them, are possible values. A missing `origin` should be read as unknown, never as safe.